**Old sandbox image: leave it in the registry**

The old sandbox image stays in use after a Kubernetes upgrade of self-hosted Claude Managed Agents, because some existing sessions continue to run on it. When you build images from the new archive, tag them with the new release number and push them, add them alongside what the registry already holds. Deleting the earlier sandbox image is not part of the upgrade.